**The Enterprise seat**

The Enterprise seat is the single seat type on usage-based Claude Enterprise plans. It is priced per user per month and billed annually. Each one includes access to Claude on web, desktop and mobile, as well as Claude Code. This single-seat model applies to all new Enterprise plans, with one exception: HIPAA-ready Enterprise organizations are not eligible for it.